**Reading the reasons, cycle number and token totals of an outcome evaluation**

To see which criteria failed and why after a `needs_revision` verdict in Claude Managed Agents on Amazon Bedrock (beta), read the human-readable `explanation`. The tokens spent by all grader model requests in that cycle are totaled in `usage`. The revision cycle number, counted from 0, is `iteration`. The evaluated outcome is identified by its `outc_` ID in `outcome_id`, while `outcome_evaluation_start_id` points back to the event that opened the cycle. All five fields are on the `span.outcome_evaluation_end` event.